**Where can I see how much of my Claude API rate limits I'm using? And whether caching is actually happening?**

Open the Usage page in the Console, Anthropic's web console for developers. It has rate limit charts, launched on September 5, 2025, that let you monitor two things over time: your API rate limit usage and your caching rates. Both of your questions are therefore answered on one page. Because the charts cover a span of time rather than a single moment, you can compare how those numbers looked before and after a change to your application.